**Keeping a device on its managed profile**

Each device running Claude Desktop on a third-party provider (3P) should get its main configuration through a single channel. From version 2.37337.0 onward, a managed profile can be displaced when the user signs in to an organization, any organization, that uses the Enterprise Admin Console. Admins block this in the profile by giving `deploymentMode` the value `3p`, adding `disableDeploymentModeChooser` on releases earlier than 4.16336.0. To permit just their own organization, they set `forceLoginOrgUUID`, which also works together with the console.